Porting a report from Python to a plain cURL job, a developer at an architecture practice notices that several claude.ai projects have vanished from the output, though the request parameters are identical.

The cost report in the Usage and Cost Analytics API is paginated. The SDK and the `ant` CLI request every page automatically, which is why this Python loop saw all rows:

```python
rows = client.beta.organization.analytics.cost.list(
    starting_at="2026-11-01T00:00:00Z",
    ending_at="2026-12-01T00:00:00Z",
    group_by=["claude_project_id", "tags.claude_project[cost_code]"],
    limit=1000,
)
for row in rows:
    print(row.cost.amount)
```

With cURL, the caller fetches each page. The job must check `has_more` in the response, send the same request again with `page` set to the response's `next_page` value, and repeat until `has_more` is `false`. Grouping by project and project tag is a Claude Enterprise beta feature (header `analytics-usage-cost-2026-08-24`).